**Idle compaction: wider coverage in Claude Code 2.1.314**

Idle compaction, the Claude Code feature that summarizes a long conversation left idle, was changed in version 2.1.314 to run in more setups. It also runs for subscribers who have telemetry turned off. In addition, it runs on Bedrock, Vertex, Foundry and LLM gateways, with a condition for those four: the one-hour prompt cache has to be on.